**Two reset clocks for paid Claude subscribers**

On a paid Claude plan, usage is tracked on a short cycle and a long cycle. The short cycle lasts five hours, and the allowance tied to it is called the session limit. The long cycle lasts a week, and the allowances tied to it are the weekly limits, which refill once per week. Verified Ultra accounts are exempt from the five-hour one. Settings > Usage in Claude shows the time left in the current session and the next weekly reset time.